A youth soccer coach loves the drill picker Claude made for his iPhone Home Screen. He copies its link and texts it to his assistant coach, who writes back that it won't open.

Nothing is broken. Custom widgets made with Claude for iOS can't be shared, either in the app or on the web. If the owner copies a widget's link, that link opens only for the owner.

The assistant coach can still have a drill picker by asking Claude in a chat for her own widget, and the head coach can tell her how he described his. She needs a Pro, Max, or Ultra plan, where custom widgets are in beta, along with the latest Claude app on an iPhone or iPad with iOS 26.4 or iPadOS 26.4 or later.